`connector_request_denied` is the error code, sent with HTTP `400`, that Approve Connector Request returns when the Connector Request is `denied`. The beta endpoint, available to Claude Enterprise organizations, refuses because enabling a connector with nobody waiting would leave the status `denied`. Two fixes exist: enable the connector in claude.ai's settings, or remove any Connector Request Block and approve after a member asks again.